**Q: Where does the Zoom plugin's Windows Video SDK join sample get its token and session name from?**

It loads them from a file named `config.json`, which has four keys. `jwt` holds the JWT token used to join, `session_name` names the session, `password` is the session password, and `user_name` is the name the client joins under. The file shipped with the Session Join Pattern example in anthropics/knowledge-work-plugins looks like this, and its values are sample placeholders to replace with your own:

```json
{
  "jwt": "eyJhbGciOiJIUzI1NiIsInR5cCI6IkpXVCJ9...",
  "session_name": "my-session",
  "password": "",
  "user_name": "Bot"
}
```

The example's `LoadConfig` function falls back to an empty string when `password` is absent and to `"Bot"` when `user_name` is absent.